**Style guide entry: alert on Claude Tag error codes, and show the message**

Several error codes in the Claude Tag API (a beta for Claude Enterprise organizations) have more than one message, and braces in a message mark a part that varies. Alert rules should therefore key on `error.details.error_code` and display the message as context.

**One code, three messages.** `slack_channel_set_up_settings_conflict` is the `409` returned when another change overlaps a Slack channel setup request. It arrives with any of these, where "place" means a channel or workspace:

```text
the settings changed while this request ran; read them again and retry
the place was removed while this request ran; read it again and retry
the channel changed while this request ran
```

A rule that searches for "retry" catches only the first two.

**One code, two templates.** `cmek_not_ruled_out` concerns organizations that may use customer-managed encryption keys (CMEK). Its messages are:

```text
{field}: entries cannot be added through this API for an organization that may use customer-managed encryption keys
this API stores no {credential or domain} for an organization that may use customer-managed encryption keys
```

The related code `cmek_operation_unsupported` has nearly the same wording, with "uses" where these say "may use".

**Grouping codes.** Refused changes to a Bundle's instructions, repositories, plugins, credentials, or domain entries produce four Bundle codes, each with status `400`. This Python function groups them for a parsed response body:

```python
BUNDLE_CODES = {
    "bundle_on_call",
    "bundle_attachment_not_supported",
    "cmek_operation_unsupported",
    "cmek_not_ruled_out",
}

def is_bundle_error(body):
    details = body["error"].get("details") or {}
    return details.get("error_code") in BUNDLE_CODES
```

Handle a response with no code, or an unlisted code, by its HTTP status.